# Administrator questions about Server-side Auto mode checks

These answers cover Claude Desktop on an LLM gateway. **Server-side Auto mode checks** (`inferenceGatewayAutoModeServerChecks`) controls whether the model provider reviews Auto mode's actions or Claude Code's built-in safety check does, until that check ends on February 16, 2027.

**My Auto mode test turn failed, and the diagnostic report has nothing but a `requested` line. What happened?**
The `requested` state of `cli_api_auto_mode_server_check` records that the session asked for the provider's review. When the turn then fails, that request got an error.

**We set `CLAUDE_CODE_AUTO_MODE_SERVER` to `0`. Does that keep the checks off?**
Not by itself. Claude Desktop's own setting has priority over the Claude Code variable, so set `inferenceGatewayAutoModeServerChecks` to `false` even on those devices.

**The toggle in the in-app configuration window already looks off. Is there anything to do?**
Yes. Under **Connection**, turn **Server-side Auto mode checks** on and then off again. If the device takes its settings from that window, finish with **Apply Changes** and **Save & Restart**. If you are building a profile to deploy, use the **Export** menu.

**Why do users see a warning now that the key is `false`?**
Starting January 6, 2027, Claude Desktop 19.9903.1 or later displays one wherever the key is `false` while Auto mode is allowed. Two actions clear it: removing the key after your gateway passes the Auto mode check test, or turning off **Allow Auto mode** (`autoModeEnabled`).

**Can we suppress the warning without doing either?**
For a limited time. With `disableConfigDeprecationWarnings` set to `true`, the warning stays hidden until 24 hours before the built-in safety check ends.